**Security settings common to all MCP tunnel containers**

Every service in the reference Docker Compose stack for an MCP tunnel in Claude Enterprise runs with `user: "65532:65532"` and `read_only: true`. Each one also lists `no-new-privileges:true` under `security_opt` and `ALL` under `cap_drop`, with logging options `max-size: "10m"` and `max-file: "3"`. These settings are written once and merged into `setup`, `mcp-proxy` and `tunnel-client` through the `&hardening` anchor on the block named `x-hardening`.